**Citations and JSON outputs**

Citations can't be combined with JSON outputs on the Claude API. JSON outputs, set with `output_config.format`, hold Claude's response to a strict JSON schema, while citations need citation blocks interleaved with text, and the two requirements conflict. Enabling citations alongside `output_config.format` produces a 400 error. Web search is treated differently: a request that pairs it with JSON outputs succeeds, but the returned JSON carries no citations.